**403 after adding a new call: can I edit the key's permissions?**

*Asked:* Our script on Claude Enterprise now calls one more endpoint and gets `403 Forbidden`, with a message listing scopes our key lacks. Where's the setting to grant one?

*Answered:* No such edit is possible: once an Enterprise Admin API key is created in claude.ai, you can't add a scope (a permission defining what the key allows). Replace the key instead. List every scope the script needs, the existing ones plus the missing one, and create a new key with them at https://claude.ai/admin-settings/api-access. A primary owner can select any scope, while an organization owner can select only Compliance API scopes, on a key for their own organization. Switch the script to the new key, check that its calls succeed, then delete the old key on that same page.